Delivery of event deltas, the live text previews of Claude Managed Agents (beta), is tied to a single stream connection: the one that opted in with the `event_deltas[]` query parameter, for as long as it stays open. Both stream endpoints follow this rule:

```
GET /v1/sessions/{session_id}/events/stream
GET /v1/sessions/{session_id}/threads/{thread_id}/stream
```

The first is the session-level stream and the second is a session thread stream. Reconnecting to either one does not replay earlier deltas, and a client has no means of requesting the ones it missed.